**Q: Long cached conversation on the Claude API, and I need to change effort halfway through. Editing top-level `effort` loses my message cache. Alternative?**

Use per-message effort, under the beta `mid-conversation-output-config-2026-07-01`. Append a `role: "system"` message with empty content and an `output_config` holding the new level:

```json
{"role": "system", "content": [], "output_config": {"effort": "<effort level>"}}
```

Later turns run at the new effort, and you avoid the messages-cache invalidation that a top-level `effort` change triggers. It's supported on Claude Fable 5.2 and 5.1, Claude Mythos 5.2 and 5.1, Claude Opus 5, 5.6 and 5.5, Claude Sonnet 5.6 and 5.5, and Claude Haiku 5.5 with thinking on. Availability also depends on the platform.